**Streaming Managed Agents session events in Go**

Three things can be done with the events of a Claude Managed Agents (beta) session: listing them, sending them and streaming them. Python and TypeScript developers use `list`, `send` and `stream` on `client.beta.sessions.events`. A Go developer translating that code might guess `Stream` for the third operation, and the guess would be wrong. Go's names on `Sessions.Events` are `List`, `Send` and `StreamEvents`.

```
client.beta.sessions.events.stream          # Python / TypeScript
client.Beta.Sessions.Events.StreamEvents    # Go
```